Tenants message a property-management assistant about repairs, and some threads stay open for weeks. An engineer notices that the code stamps today's date into `system` on every call, takes the date out, and deploys. New threads behave, but threads opened before the release start failing.

Preserved thinking on the Claude API explains the failures. Each `thinking` block has a `signature` that records the conversation before it, and the prefix check confirms on replay that nothing there has changed. A release that alters `system` or `tools` is an edit inside every conversation already running. A fix meant to make the code append-only can be one of those edits, as it was here.

The engineer should give the corrected `system` to new threads and keep sending each open thread the `system` and `tools` of its last successful request.